**Payroll is on the 15th and I honestly don't know if the cash will be there. Can Claude tell me ahead of time?**

Use the `/plan-payroll` skill in the Claude for Small Business plugin. Claude reads your bank balance, open invoices, bills due and incoming settlements, then builds a 30-day cash view that marks the low point and your payroll dates. That gives you a clear read on whether payroll is covered.

The next move is yours. You review the forecast and choose either to chase overdue invoices, in which case Claude drafts reminders for your approval, or to skip ahead to the next payroll.